Nobody at the gym chain can prove that anything was taken. An engineer left a laptop unlocked in a coworking space while a terminal displayed a token for the MCP tunnel that links Claude Enterprise to the class-scheduling servers. The team's instinct is to watch for odd behavior for a week.

Claude Enterprise's leak response doesn't require proof. It applies when a connect token or a setup token is found where others can read it, and equally when you only suspect that someone copied one.

An Owner (Owner or Primary Owner) starts immediately, opening the tunnel's page from **Organization settings > Tunnels** in claude.ai. Before revoking, the team checks two cases in order: whether this is a research preview tunnel, and whether both kinds of token or anything else could be exposed.